A museum's digital archivist has inherited a Cloudinary account from a colleague who left. She has two needs: to see what is in there by type, and to track down particular items for an upcoming exhibit.

For use with Claude, the Cloudinary Asset Management MCP Server in the Claude marketplace offers tools for both. Four of them list things: `list-images`, `list-videos`, `list-files`, and `list-tags`. The first three match the three kinds of content the server manages, which are images, videos, and files, and the fourth is named for tags. Three more tools search: `search-assets`, `visual-search-assets`, and `search-folders`. The archivist's inventory lines up with the listing tools, and her hunt for exhibit pieces lines up with the search tools, two named for assets and one named for folders.